**Why formula cells read back as `None`**

When openpyxl loads a workbook with `data_only=True` and returns `None`, Anthropic's xlsx skill points to two explanations. If openpyxl has just written the file, `None` appears everywhere because nothing has been calculated yet. Separately, a formula that evaluates to `""` comes back as `None` too. The fix for the first case is to recalculate the workbook before reading it, using the skill's `recalc.py` script, found at `scripts/recalc.py` in the skill's directory.